**Q: I've just been handed the unified Claude rollout for our Claude Enterprise org. What order should things happen in?**

The recommended rollout of unified Claude (chat and Cowork as one experience) has four stages:

1. Security review
2. Check settings
3. Pilot with a small test group while the review runs, where your security team can accept the risk
4. Whole organization, once the review clears

Begin with the security review because it takes the longest. Share the admin setup guide and the security best practices with IT, security and procurement. A review of Cowork in the cloud that is already underway carries over. Organizations using zero data retention for Claude Code, the HIPAA-ready configuration, or customer-managed encryption keys can't get unified Claude yet.